A site reliability engineer wants her change log to record exactly when each workspace joined a telemetry destination's list. So far she has stamped each line with her laptop's clock.

The Claude API supplies that time itself. Its Add a Telemetry Destination Workspace endpoint, `POST /v1/organizations/telemetry_destinations/{destination_id}/workspaces/{workspace_id}`, returns a `TelemetryDestinationWorkspace` object with four fields. `type` is `"telemetry_destination_workspace"`. `created_at` is a date-time string giving the time the workspace was added to the list. `telemetry_destination_id` holds the destination's `tdst_...` ID, and `workspace_id` holds the workspace's `wrkspc_...` ID. A 200 response has this shape:

```json
{
  "created_at": "2019-12-27T18:11:19.117Z",
  "telemetry_destination_id": "telemetry_destination_id",
  "type": "telemetry_destination_workspace",
  "workspace_id": "workspace_id"
}
```

She logs `created_at` along with both IDs and stops relying on her local timestamp.